**Whose ID goes in `PreviousMessageID`?**

*For Claude's cache diagnostics in Go, I saved the first response's ID and planned to reuse it for the whole conversation.*

Use the ID from the turn just before, not the first one forever. Cache diagnostics in the Claude Go SDK link each turn to the previous one through `PreviousMessageID`, and you send `Diagnostics` on every turn. From the second turn on, it looks like this, where `previous` is the prior turn's response:

```go
Diagnostics: anthropic.DiagnosticsParam{PreviousMessageID: anthropic.String(previous.ID)},
```

Update `previous` after each call. The opening turn has nothing to point at, so it takes an explicit null, `param.Null[string]()`, from the SDK's `.../v2/packages/param` package; an empty `anthropic.DiagnosticsParam{}` sends nothing.